The element templates file, `litigation-legal/skills/claim-chart/references/element-templates.md` in Anthropic's claude-for-legal GitHub repository, supports the claim-chart skill of the litigation-legal plugin. It holds baseline lists of elements, the points that make up a cause of action, for claim types that include securities, antitrust, employment and trade secret/IP. The file warns that its lists "are a baseline, not the controlling law." The pattern jury instruction or governing statute in the user's jurisdiction controls, and it must be confirmed before any mapping begins.